**Troubleshooting Claude enterprise search**

Enterprise search is the "Ask Your Org" project that Claude provides on Team and Enterprise plans. It searches work apps through integrations called connectors.

**The project is missing from the sidebar.** Verify that you are using a Team or Enterprise plan. Next, have an Owner check that the feature is enabled for the organization. Refreshing the browser or signing out and back in is also worth trying.

**A recommended connector won't connect.** Work through four checks:

1. An Owner has enabled the connector at the organization level.
2. You have an active account with the service.
3. Your organization's policies don't block third-party integrations.
4. You completed the authentication flow properly.

Contact your administrator or IT department if the problem persists.

**Results look incomplete.** Confirm that the relevant services were connected through the onboarding flow and that you authenticated successfully with each one. Then check your access to the content itself. Enterprise search is permission-aware: you authenticate with your own credentials, and you only see results from data that you are permitted to access in the original systems. All data access follows the organization's existing security controls and policies, so a file that is closed to you in its own service will not show up here. If access is in order, say which tools to search, add date ranges or specific keywords, and split a complex query into smaller parts.

**Connected tools have stopped working.** Open Settings > Connectors to verify the authentication status, and try disconnecting and reconnecting the problematic connector.